**Q: I noticed something called Autodesk Product Help while browsing plugins for Claude. What is it for?**

Autodesk Product Help is a plugin listed on the Claude marketplace at claude.com. Its stated purpose is to "Securely access Autodesk's help documentation." The plugin is built on the Autodesk Product Help MCP Server, the component that links an AI agent to Autodesk's official product documentation. The marketplace listing carries an "Add to Claude" link for adding it. The subject matter is Autodesk's own help content, which the server lets AI tools search, navigate and retrieve.